Shutting off direct Anthropic API access for Claude Code self-hosted runners on Kubernetes doesn't necessarily end connections in progress; those can survive, and replacing the affected runners is what cuts them. The closing itself has two parts when runners use the self-hosted Agent Proxy, which is in public beta. Take the `api.anthropic.com` hosts entry and the `direct-api` label out of the pod template, and delete the NetworkPolicy that allowed the traffic, which is named `claude-runner-direct-api`.